With an afternoon left before a release, a mobile developer named Devon has a list of missing tests and time to write only a few. He needs to know which ones cannot wait.

In the PR Review Toolkit plugin, the `pr-test-analyzer` agent, which reviews test coverage quality and completeness, attaches a number to each gap it finds. It rates test gaps on a scale from 1 to 10, and a 10 means the gap is critical and the test must be added. Devon can ask:

```
"Are there any critical test gaps?"
```

He then starts with anything rated 10 and works down from there. The scale differs from the one used by the plugin's `code-reviewer` agent, which scores issues from 0 to 100.